**Q: A colleague told me the 2026-10-08 example run in single-agent-loop-kit overlooked one sequence of subagent calls. Is that accurate?**

Your colleague is right. The synthetic production traces of the Tamberwick Home support-desk example include a chain, meaning one subagent followed by another, of `account` then `returns`. The eval of that date had no task exercising it, and the kit did not check for uncovered chains when the run was made.

That gap has since been addressed in `anthropics/single-agent-loop-kit`. The kit now checks chain coverage with `chain_coverage.py`. Task t13 was added afterwards for the `account` then `returns` chain, along with six more tasks that watch for other breaks.